**`claudeCode.newLook`**

`claudeCode.newLook` is a VS Code setting for Claude Code, Anthropic's agentic coding tool. It was added in version 2.1.333 and lets a user try a new look for the Claude Code panel. The setting does not take effect the moment it is changed; it applies after a reload.

```
claudeCode.newLook
```